A factory's platform team runs a maintenance-log assistant on a private cluster whose signing keys can't be fetched from the public internet. They want it to call the Claude API without a stored key, and are listing what to gather before booking time for the job.

Workload Identity Federation, which accepts tokens signed by an identity provider the team already operates, has three prerequisites.

First, the person configuring it needs the admin role in the Anthropic organization. Second, there must be an OIDC-capable identity provider whose JWKS endpoint is reachable. The JWKS is the set of public keys used to verify token signatures. For an air-gapped cluster, a JWKS document that can be pasted in serves instead, which is the route for this team. Third, the assistant itself has to be able to obtain an identity token from that provider.